A pre-release build produced some of the numbers in Anthropic's cost-optimization guide for Claude Platform. In those same runs, the count of attempts handled by a fallback model (another model answering instead of the one under test) was zero. The runs in question took place on September 24, 2026, and the model they measured was Claude Sonnet 5.5.